# Decision guide: choosing an effort level for Claude Opus 5.5 on coding tasks

Effort is a per-request setting on the Claude Platform that exchanges cost for intelligence. The measurements below come from Anthropic's internal runs of Claude Opus 5.5 on a subset of SWE-bench Pro, a software engineering benchmark. They are a guide to confirm on your own tasks.

## Know the starting point

A request that leaves effort unset runs at the model's default, and defaults are not uniform. Claude Opus 5.5 starts at `medium`. Claude Sonnet 5.5 starts at `high`, and so does Claude Fable 5.2 on the Messages API. Comparing Claude Opus 5.5 with Claude Sonnet 5.5 at their defaults therefore compares two different effort levels.

## Compare the levels

| Claude Opus 5.5 effort | Score relative to `high` | Cost per task relative to `high` |
| --- | --- | --- |
| `low` | about 8 points lower | about a third |
| `medium` (default) | about 2.5 points lower | about 70% |
| `xhigh` | about 1.4 points higher | 2.5 times |

- Choose `low` when the saving matters more than a gap of about 8 points.
- Stay at `medium` when about 2.5 points is an acceptable price for spending roughly 30% less than at `high`.
- Move from `high` to `xhigh` only when about 1.4 more points justify 2.5 times the spend.

## Check the output cap

These runs capped each turn at 16,384 tokens. For Claude Opus 5.5, the cap truncated 2 attempts at `xhigh` and none at `low`, `medium` or `high`. Claude Sonnet 5.5 never hit it at `medium` or `high`. Claude Fable 5.2 hit it on 8 of its 463 attempts at `high`, which were scored as failures, and on none at `low`. When raising effort or changing models, count the cut-off attempts under your own cap.